**A colleague told me Garvan's Joseph Powell traced about 40% of genetic disease factors to cell-level mechanisms, and that drugs already exist for most of them. True?**

The first half matches Powell's claim, but the second half is backwards. Professor Joseph Powell of the Garvan Institute of Medical Research said in an interview with Anthropic that his team, by analysing its genomic data on individual cells, had identified the specific mechanisms by which about 40% of all disease genetic factors act at the level of individual cells. On treatments, he said that some of those mechanisms are already addressed by treatments on the market. "But in the vast majority of cases, there are not," he added.